A harness may route one Claude conversation to several models, each with a separate prompt or tool list. After a release, every model should continue with the `system` and `tools` it last used. Trouble remains when one model reads thinking from another and tests it against the preceding conversation, because the per-model setup fails that prefix check. The remedy, available with `adaptive` thinking, is applied to requests for the model doing the checking: send `"drop_block"` as the value of `prefix_mismatch_behavior`.